`service_tier`, a parameter of `anthropic.messages.create` in the Anthropic Ruby SDK, can be written in two ways: as the constant `Anthropic::MessageCreateParams::ServiceTier::AUTO` or as the literal `:auto`. When the program runs, the constant is simply `:auto`. The benefit of the constant is that it keeps its tagged type, which Sorbet's `T.reveal_type` reports as `T.all(Anthropic::MessageCreateParams::ServiceTier, Symbol)`.

```ruby
anthropic = Anthropic::Client.new
anthropic.messages.create(
  max_tokens: 1024,
  messages: [{role: "user", content: "Hello, Claude"}],
  model: Anthropic::Model::CLAUDE_OPUS_5_6,
  service_tier: Anthropic::MessageCreateParams::ServiceTier::AUTO
)
```